Marguerite runs a small events company and has had a freelancer build a weather add-on for her AI assistant. She wants to try it on her office laptop, where she installed Claude's desktop app a long while ago and hasn't touched it since.

The add-on is a Model Context Protocol (MCP) server, and Claude for Desktop is an existing MCP host, meaning an application that can connect to such servers. Testing a server with it starts with the app itself. It has to be installed, and a copy that is already on the machine should be updated to the latest version. The latest version can be installed from https://claude.ai/download.

So Marguerite updates her old copy first. After that, the server gets its entry in the app's configuration file, `claude_desktop_config.json`, and she restarts Claude for Desktop.